A VP of engineering has approved an AI coding tool for several teams, and the board now wants to know whether the money is well spent. She has anecdotes from developers but no numbers.

"A quickstart to measuring the return on your Claude Code investment" addresses this gap. Kashyap Coimbatore Murali wrote the guide, which is the file `claude_code_roi_full.md` in the GitHub repository anthropics/claude-code-monitoring-guide. It walks through setting up observability for Claude Code with OpenTelemetry metrics, meaning the usage and cost measurements that Claude Code can export. The setup it covers runs from configuring Prometheus, which provides dashboards and historical data, through to automated reporting. The stated purpose is to let engineering leadership make data-driven decisions about their AI tooling investment, so the VP can have her team follow it and report measured figures.